A dental group's systems administrator already has a signed BAA (business associate agreement) with Anthropic and HIPAA readiness enabled. He plans to let front-desk staff draft letters from patient charts in the desktop app, with requests going through the group's AWS workspace.

He is configuring Claude Desktop on third-party (3P), the deployment mode that routes inference through a chosen provider, and he picked Claude Platform on AWS. Anthropic's BAA doesn't cover Claude Desktop on Claude Platform on AWS or on Claude Models on Google Cloud (Anthropic managed), even with HIPAA readiness enabled. On both providers, conversations are sent to Anthropic, and protected health information (PHI) must stay out of those sessions.

For chart work, he can configure Amazon Bedrock instead, where the app sends no user data, prompts, or completions to Anthropic. That requires a BAA with the cloud service provider and a HIPAA review of any MCP servers before connecting them.